**I'd rather not use the SDK helper. What are the steps to build a live preview of a Claude Managed Agents reply by hand?**

With `agent.message` previews enabled through `event_deltas[]` on a Claude Managed Agents (beta) stream, keep a temporary map and handle events as they arrive:

1. On `event_start`, note the announced `id`.
2. On each `event_delta`, append `delta.content.text` to the entry at `(event_id, delta.index)` and render the running text. The first delta for an index creates its entry.
3. When the buffered `agent.message` arrives, match it by `id`, discard the accumulated preview, and render the message's own content.

Also close any preview still unreconciled on `span.model_request_end`, since no further deltas will come for it.